**One callback, two kinds of flows: when is `state` really unknown?**

*Our callback code for Claude sign-in looks `state` up among saved connector requests and errors if it's absent. Correct?*

That check is too narrow. In sign-up from a Claude connector (a beta service), a returned `state` is unmatched only when two lookups both fail: it isn't tied to a saved Claude request, meaning the authorization request that Claude sent your server, and it isn't tied to a flow that your own product started. Check both before you reject it.

When neither matches, redirect the browser to an error page on your own site, not to Claude's `redirect_uri`. Handle a missing or wrong `iss` on the callback the same way.